"Your time with Claude" is the section of Claude's monthly recap that presents usage figures for the selected period. It shows three headline stats: the most active day, the peak hour, and the total number of conversations. Below them, a daily activity chart shows how conversations were spread across the period. The monthly recap is offered to Free, Pro, Max, and Ultra users, not Team or Enterprise, and it appears only when memory is turned on.